A paralegal at a shipping company opens Monday's batch of draft check-in emails to the firm's outside lawyers. Each file has an extra quoted paragraph under the sign-off, and she wonders whether it belongs in the message she copies out.

It does not. That paragraph is the "send gate," a closing note that the `/oc-status` skill tells Claude to append to every markdown status-email draft. The skill is part of the litigation-legal plugin in Anthropic's claude-for-legal GitHub repository, and it drafts weekly status requests to outside counsel (OC). The note sits immediately below the email body and above the run metadata. It is addressed to the reviewing attorney and opens, "This is a draft status email for attorney review before sending to outside counsel." The skill's instruction is to strip the note before sending, so she leaves it out once the attorney has reviewed the draft.